When `ZoomVideo.createClient()` fails on a page that loads the Zoom Video SDK from the CDN, the cause is a naming difference between builds. NPM projects get the name through `import ZoomVideo from '@zoom/videosdk';`, but the CDN script provides no `ZoomVideo`. The Zoom plugin's guide has CDN users define it themselves from the `.default` property of the global the CDN does export, `WebVideoSDK`:

```javascript
const ZoomVideo = WebVideoSDK.default;
const client = ZoomVideo.createClient();
```